Which API paths are affected by the fact that Claude Managed Agents lacks HIPAA eligibility and, with one exception, zero data retention (ZDR) eligibility? The status of this beta product reaches the paths for agents, sessions and environments, which are `/v1/agents`, `/v1/sessions` and `/v1/environments`. The one exception concerns ZDR only and covers self-hosted Managed Agents under Legacy ZDR.